`createCompPerfChart` and `createPEChart` are the peer comparison helpers in the S&P Global plugin's earnings-preview-beta report template. The first rebases each ticker's prices to 100 by dividing by the first value. It draws the subject company (`isSubject: true`) as a solid line of width 3 and competitors as dashed lines of width 1.5. The second sorts companies by LTM P/E (last-twelve-months price-to-earnings) in descending order into a horizontal bar chart (`indexAxis: 'y'`), with the subject in navy and peers in light blue.

```js
data: ds.data.map(v => (v / base) * 100),
borderWidth: ds.isSubject ? 3 : 1.5,
borderDash: ds.isSubject ? [] : [4, 2],
```